A user who has just received a graded report may want to ask the agent a question about it, or request another deliverable. In Claude Managed Agents (beta), both can happen in the session that produced the report. The question goes in as a conversational turn, and the new deliverable goes in as a new outcome with its own rubric. What makes the session reusable is that the earlier outcome has reached a terminal result: `satisfied`, `failed`, `max_iterations_reached` or `interrupted`.